Model choice is unrestricted but version choice is fixed when Claude fetches webpages and PDFs from a Microsoft Foundry deployment hosted on Azure. Every model can do it through the Messages API, yet only basic fetch is supported. Code written around `web_fetch_20260209`, `web_fetch_20260309` or `web_fetch_20260318` asks for versions that Azure hosting does not support, so it cannot count on cache bypass, response inclusion, or dynamic filtering (code-based trimming of fetched content). The web fetch tool type to send in that environment is `web_fetch_20250910`.